**Using the Tax or VAT ID field while subscribing to Claude**

The optional Tax or VAT ID field accepts a subscriber's tax number during signup for Claude Pro, Max or Ultra. Using it follows a fixed order:

1. Enter your address information.
2. Wait for the field to appear, which happens if the address is eligible for tax purposes.
3. Type the Tax or VAT ID into it.

A correctly entered ID lets you proceed with the signup.